**A raw format dict passed to a helper method**

Being on a helper method does not exempt a dict-style structured-output format from editing when a Python project upgrades to `anthropic` 1.x. The sole exemption is the helper form `output_format=Model`. Any raw dict, wherever it appears in Claude API calls, is nested under a `"format"` key, and the parameter that receives it is `output_config`.

```python
# before
output_format=fmt
# after, when fmt is a raw dict
output_config={"format": fmt}
```